Before letting his team draft prospect messages with Claude, a sales manager wants to know what happens between a rep's request and a message going out.

The compose-outreach skill in the partner-built Common Room plugin, found in Anthropic's knowledge-work-plugins repository, follows seven steps:

1. Look up the target company or contact in Common Room.
2. Search the web for external hooks if Common Room's signals are thin.
3. Read the contact's Spark summary, which describes persona and background, if it is available.
4. Identify the best hooks, meaning the reasons to reach out now.
5. Generate all three formats: an email, a call script and a LinkedIn message.
6. Annotate the choices behind the drafts.
7. Enroll the contact in a sequence, only when the seller wants to send.

The first six steps research, draft and explain. Real outreach is sent only through the seventh.